Omar, a new warehouse planner, has been messaging Claude privately in Slack for about a week without ever signing in to a Claude account. Today Claude asks him to connect one before it continues.

He has reached the end of a limited allowance in Claude Tag, Claude's Slack integration for Team and Enterprise plans. In a workspace where Claude Tag is on and direct messages are allowed, a member with no connected Claude account can DM it one-to-one on the organization's usage balance. Slack guests are excluded. The allowance ends at whichever comes first:

- 7 days from the first such DM, or from starting the daily briefs Claude Tag offers
- $50 of usage, or the organization's default limit for channels if that is lower
- 50 sessions

Once Omar connects a Claude account, his one-to-one DMs bill to his own seat.